"Training cohorts" closes the list of five iOS Video SDK scenarios in the Zoom plugin, a partner-built Claude plugin within Anthropic's knowledge-work-plugins repository. The scenario uses session templates for cohort classes along with facilitator controls. On the iOS side, it also calls for multi-scene layout handling with predictable lifecycle cleanup.